Priya, a consultant, needs a picture of her client's onboarding process that looks good enough to screenshot for a board presentation. She has a clear look in mind and wonders whether she can tell Claude about it up front.

She can. A prompt asking Claude for a process flowchart can name the diagram type and the design. One example asks for a Sankey flow diagram, a chart of flowing bands whose width shows volume, and spells out the styling:

```text
Create a Sankey flow diagram with organic curved paths. Make it screenshot-worthy with professional, bold typography and a natural color palette. Enable interactive zoom and pan with smooth Bezier curves. Apply Tufte-level information design.
```

Priya uploads the procedure document, explains what the chart should help viewers understand, and adds design instructions like these to the same message.